Once a streamed answer from Claude finishes, a museum's audio-guide editor needs the whole message as one object, to store beside the exhibit record. What the PHP code has is a sequence of events.

Four steps in the Anthropic PHP SDK turn those events into the final message, using the `MessageAccumulator` class. Create it with `forMessages()`, hand it every event through `accumulate()`, confirm with `isComplete()` that the stream didn't end early, and read the result from `message()`.

```php
use Anthropic\Lib\Streaming\MessageAccumulator;

$stream = $client->messages->createStream(
    model: 'claude-opus-5-6',
    maxTokens: 64000,
    messages: [['role' => 'user', 'content' => 'Write a script about the bronze helmet']],
);

$accumulator = MessageAccumulator::forMessages();
foreach ($stream as $event) {
    $accumulator->accumulate($event);
}
if (!$accumulator->isComplete()) {
    throw new RuntimeException('The stream ended early');
}

$message = $accumulator->message();
```

A stream from `->beta->messages` starts from `forBetaMessages()` instead. The named parameters require SDK v0.5.0 or later.